Claude's Microsoft 365 connector uses two apps in an organization's Microsoft tenant:

* **M365 MCP Client for Claude**, app ID `08ad6f98-a4f8-4635-bb8d-f1a3044760f0`
* **M365 MCP Server for Claude**, app ID `07c030f6-5743-41b7-ba00-0a6e85f37c17`

A Microsoft Entra Global Administrator who approves the connector without a Claude account has to add both apps to the tenant and approve both. The tenant is the organization in Microsoft Entra.